**`current-audio-change` and `active-speaker`**

`current-audio-change` and `active-speaker` are two audio-related events that the Zoom plugin's Session Join Pattern registers on the web Zoom Video SDK client. The payload of `current-audio-change` has the fields `action` and `type`, which the example logs. The payload of `active-speaker` is an array, and the example reads `userId` from the first entry only after confirming that the array is not empty.

```javascript
client.on('current-audio-change', (payload) => {
  console.log('Audio change:', payload.action, payload.type);
});

client.on('active-speaker', (payload) => {
  if (payload.length > 0) {
    console.log('Active speaker:', payload[0].userId);
  }
});
```